**Should `cmaServer` stay in the egress block once I list the server under `hosts`?**

*Writing the no-internet config for self-hosted Claude Managed Agents on Kubernetes. The server seems to appear twice. Can I delete `cmaServer`?*

Keep both. `closed.hosts` supplies the server's IP address, because a `closed` sandbox has no DNS. `cmaServer` opens the path to the server pods, selected by namespace `cma-server` and label `anthropic.com/role: server`, on port 8400. Swap the entire `egress` block in `cma-values.yaml` for this one, with your server's address:

```yaml
egress:
  mode: closed
  closed:
    hosts:
      - name: cma-server.cma-server.svc
        address: 10.96.0.20   # your server's address
  cmaServer:
    pods:
      namespace: cma-server
      matchLabels:
        anthropic.com/role: server
    port: 8400
```

Applying it to an existing install permanently deletes every session's `/workspace` files, so copy out what you need first.